A board member at a relief charity hears that a peer organization used an AI model to sort community complaints faster. She wonders whether the benefit stopped at the complaints desk or reached other departments too.

The customer story on Prosper Global published on claude.com addresses that question. Prosper Global is a global humanitarian organization running more than 200 programs across 30+ countries. Much of the story concerns its Community Accountability Reporting Mechanism (CARM), the channel through which the people it serves ask questions, make suggestions or report problems. The story says the gains from Claude extended well beyond that one team. Emily Joy, a director on Prosper Global's corporate partnerships team, pointed to "the work that Claude has enabled that just wouldn't have been possible before." The examples that follow her remark come from monitoring, evaluation, and learning work and from staff without developer skills running their own reports.